Leave headroom in two places before summarizing a Claude API conversation that will not pause. Context space is needed because new turns pile onto the unshortened history right up to the swap, so the summary must be requested while those extra turns still fit. Rate limit capacity is needed because the summary call is counted the same as any request and overlaps with the conversation's own, leaving two open together. Both considerations come with background compaction, the Claude Platform beta enabled by `compact-2026-09-04`.